**Worked example: reading a Google Cloud project that uses Claude**

An engineer inherits a Google Cloud project with two services that call Claude and must report how each is authorized and billed.

The first service is written in Java and uses the Anthropic SDK's `VertexBackend`. A client name containing `Vertex` marks Claude Models on Google Cloud (Google managed), the offering in which Google operates Claude models within Agent Platform. Equivalent names are `AnthropicVertex`, `AnthropicVertexClient` in C#, `vertex.WithGoogleAuth()` in Go, `Anthropic\Vertex\Client` in PHP, and `Anthropic::VertexClient` in Ruby. The engineer records that access comes from Agent Platform IAM roles and that Google Cloud bills the calls as Agent Platform usage.

The second service runs under an identity that holds `roles/claude.user`. This role is one of three that belong to Claude Models on Google Cloud (Anthropic managed), the others being `roles/claude.admin` and `roles/claude.viewer`. In this offering, Anthropic operates the Claude API, and billing goes through Google Cloud Marketplace.

Both services authenticate with Application Default Credentials. That is no clue to the offering, because each one accepts Google Cloud credentials. It also does not mean that a single grant covers both, since access to each offering is given on its own through that offering's IAM roles.

For the finance team, the engineer notes that both sets of charges land on the Google Cloud bill: the Java service's as Agent Platform usage, and the second service's by way of Google Cloud Marketplace.